**Staying on an older Opus or Sonnet behind a gateway (Claude Code)**

Keeping an older Opus or Sonnet after updating to Claude Code 2.1.352 takes a variable: `ANTHROPIC_DEFAULT_OPUS_MODEL` for Opus or `ANTHROPIC_DEFAULT_SONNET_MODEL` for Sonnet. To see which Opus, Sonnet and Haiku versions are on offer, run `/model`, which lists them as of that release. Both points apply to the Claude apps gateway, whose defaults 2.1.352 updated.